**In my Python app on Kubernetes, should I open the mounted service account token myself and hand it to the Anthropic client?**

You don't need to. When the pod is configured for Workload Identity Federation (WIF), the Anthropic Python SDK's constructor takes no credentials. It picks up `ANTHROPIC_IDENTITY_TOKEN_FILE`, `ANTHROPIC_FEDERATION_RULE_ID`, `ANTHROPIC_ORGANIZATION_ID`, `ANTHROPIC_SERVICE_ACCOUNT_ID` and `ANTHROPIC_WORKSPACE_ID` from the environment, then reads the token file itself.

```python
import anthropic

client = anthropic.Anthropic()

message = client.messages.create(
    model="claude-opus-5-6",
    max_tokens=1024,
    messages=[{"role": "user", "content": "Hello, Claude"}],
)
print(next(block.text for block in message.content if block.type == "text"))
```

This sends one message to `claude-opus-5-6`. The last line looks through the response's content blocks and prints the first one whose type is `text`.